**Q: A colleague told me the plugin-dev template for code-analysis agents asks them to mention good things too, not only problems. Is that right?**

Your colleague is right. The analysis agent template in system-prompt-design.md, the system prompt reference in Anthropic's plugin-dev toolkit, lists "Positive observations included for balance" as one of its four quality standards. The other three concern the problems that the agent reports. Every finding includes a file:line reference, meaning the file and line where it occurs. Issues are categorized by severity as critical, major or minor. Recommendations are specific and actionable. In the template, the standards appear as:

```markdown
**Quality Standards:**
- Every finding includes file:line reference
- Issues categorized by severity (critical/major/minor)
- Recommendations are specific and actionable
- Positive observations included for balance
```